**Checking that a pre-warmed clone is actually used**

You built a repository clone into your runner image to skip the cold clone, and you want proof that Claude Code's self-hosted runner uses it. A usable clone sits at the path the runner looks in, belongs to the runner's user, and has an `origin` remote. To see the runner's verdict, launch it at debug log level and open a session on the repository. Success prints `Prefetched repo found at` and a path; failure prints `No prefetched repo, fresh init at` and the path it searched. The option is `--log-level debug`. Self-hosted environments are a public beta for Team and Enterprise plans.